Anthropic's 2026 State of AI Agents Report shows startups and SMBs reporting time gains from AI coding agents less often than larger organizations in every development activity it lists. For code generation, 40% of startups and SMBs reported gains, against 63% of mid-market companies and 62% of enterprises. For codebase navigation, the shares were 35%, 53% and 56% respectively.